Omar looks after thirty GitHub repositories at an online retailer. Most see ordinary feature work, one holds routine internal scripts, and one contains the checkout service that the business can't afford to break. Paying for the same depth of automated review everywhere seems wrong to him.

Code Review, Claude's pull request review feature on Team and Enterprise plans, lets him vary it. An Owner or Claude Ship admin chooses one review level, meaning how thorough each review is, for the whole organization, and can then override it for individual repositories.

As a Claude Ship admin, Omar can leave the organization on Standard, the default. He overrides the scripts repository with Quick, the fastest and lowest-cost level, and the checkout repository with Deep, the most thorough pass, accepting that it takes the longest and costs the most.